Which permissions does a new hire need before being handed the storage rollout? A payroll-software company is asking, since it wants retained Claude prompts from its business clients kept in its own bucket. The hire can edit resources in Google Cloud but is an ordinary member on the Anthropic side.

Setting up Enterprise Frontier Safeguards (EFS) on Claude models on Google Cloud (Google managed), a beta that Google Cloud calls Preview, calls for two roles. One is Owner on the Google Cloud project, which must carry no production traffic and serve only end customers with EFS. The other is Organization Admin in the Anthropic organization.

The organization has conditions of its own. It must be on the Claude Console (platform.claude.com), and it must have been created as a company. One created through Google Cloud Marketplace doesn't meet the prerequisite.